Rosa maintains three agents on the Claude API, and all three struggle on long jobs. Her tutoring bot piles up hours of back-and-forth. Her log analyzer fills its window with huge file dumps. Her grant-writing helper forgets everything overnight. She had been looking for one fix for all of them.

Each symptom is a different kind of context growth, so her first step is to identify the kind before picking a tool. Long accumulating dialogue calls for compaction (`compact_20260112`, beta header `compact-2026-01-12`), which summarizes the conversation. Bulky tool results that can be fetched again call for tool-result clearing (`clear_tool_uses_20250919`, beta header `context-management-2025-06-27`), which drops old payloads. Knowledge that must survive between sessions calls for the memory tool (`memory_20250818`, no beta header), which keeps notes outside the window. The tutor gets compaction, the analyzer gets clearing, and the grant helper gets memory.